Mei administers laptops at a logistics company whose network proxy inspects encrypted traffic using a corporate root certificate. Before rolling out Claude Code on Amazon Bedrock, she starts drafting extra certificate instructions just for the AWS calls.

She can drop the draft. Claude Code applies its CA certificate store configuration, which determines the certificate authorities it trusts, to its requests to AWS, including:

- Model discovery
- Token counting
- The STS and SSO role-credential calls that resolve AWS credentials
- The Bedrock setup wizard's credential verification and model checks

For these requests, a corporate root certificate in the OS trust store or in the `NODE_EXTRA_CA_CERTS` bundle needs no Amazon Bedrock-specific setup. Mei should still check versions: before v2.1.260 this configuration applied only through a configured proxy, and one wizard credential lookup ignored it before v2.1.261. She deploys v2.1.261 or later.